`between_tools` thinking doesn't continue when Claude Sonnet 5 takes over from Claude Sonnet 5.5. In server-side fallback, the Claude API beta that retries a refused request through the `fallbacks` field, the Claude Sonnet 5 attempt runs with this setting:

```json
"thinking": {"type": "disabled"}
```

That attempt returns no thinking text.